Create a plugin, when it returns `registration_pending` in the Claude Plugins API, has already created the plugin; what did not finish is registering its skills with claude.ai. Sending the create again returns `409 plugin_name_taken`. Upload the same files as a version of `details.plugin_id` instead. Neither `x-should-retry: false` on the response nor a first-version scan that is still `processing` is a reason to hold back. If that upload succeeds, continue with the version in its response.